# Authentication and model access in Claude Code

Signing in to Claude Code and having access to a particular model are separate matters, and each fails with its own message.

One way to sign in is the `/login` command, which opens a browser and waits for a callback on localhost. Over remote SSH, in a devcontainer, or behind a strict firewall, that callback is often blocked, and the terminal shows "Waiting for authentication…" without ever finishing. The manual flow handles this case. The user copies the URL printed in the terminal, logs in with any browser, and pastes the returned code back into the terminal.

Another way is an API key in the `ANTHROPIC_API_KEY` environment variable. Setting the variable is not sufficient on its own. Claude Code asks once, on first use, whether to trust the key, and the key takes precedence over an OAuth session only after the user approves it. A missing approval is one of three common reasons for a "Not authenticated" message while a key is set. A second is that the key was exported in a different shell, which `echo $ANTHROPIC_API_KEY` reveals. The third is that the key is a Console key while the organization requires SSO login instead.

Successful authentication still leaves the question of access. When every request fails with 403 or "model not available", the account exists but cannot use the model that Claude Code is requesting. A user with an Enterprise seat should confirm that the seat is active in the organization's admin settings. On Bedrock or Vertex, the specific Claude model has to be enabled in that region or project. Running `/model` and picking a model known to be accessible is a quick workaround.